Omar freelances for a museum and a travel agency, and he belongs to both clients' organizations in the Claude Console. He is starting on the museum's audio-guide script writer and wants his laptop's calls to Claude to go to the museum's workspace.

With the `ant` CLI installed, he signs in to the Claude API using one command:

```bash
ant auth login
```

His browser opens. On a first sign-in, anyone who belongs to more than one organization selects an organization, so Omar picks the museum. Next he selects a workspace within it. A developer in a single organization only has the workspace to select.

The CLI then stores an access token on his computer for the workspace he chose. That token is short-lived and covers one workspace, and Omar has no key to create or copy.